# Porting note: one `limit`, different results in the Python SDK and the `ant` CLI

An administrator of a Claude Enterprise organization with 340 members had a Python script that printed the roster through the Admin API, most recently added members first:

```python
import anthropic

client = anthropic.Anthropic()

users = client.organization.users.list(limit=20)

for user in users:
    print(f"{user.id}: {user.email} ({user.role})")
```

It printed 340 lines. After the job was rewritten for the `ant` CLI with `--limit` set to 20, it printed 20. Both tools were working correctly.

The SDK requests further pages as the loop iterates, so `limit=20` is a page size and never a cap on the total. The CLI reads `--limit` as the total number of results for member and invite lists. For group and role lists, the same flag sets the page size.

Those two families of lists also page differently over HTTP:

- **Members and invites** page by ID. A member response carries a `data` array whose objects have `type` (`"user"`), `id`, `email`, `name`, `role` and `added_at`, and next to the array sit `has_more`, `first_id` and `last_id`. The request accepts `limit` (20 when omitted, 1,000 at most) and either `before_id` or `after_id`, never both. Paging continues from those IDs until `has_more` comes back `false`.
- **Groups and custom roles** page by opaque cursor. The `next_page` value from one response goes, exactly as received, into the `page` parameter of the following request, and a `next_page` of `null` marks the end.

For the roster, the administrator could keep the Python loop or give the CLI a `--limit` that covers all 340 members. A later port of the group listing would not be cut short this way.